An in-house employment lawyer at a logistics company has two dozen employees out on leave at any given time. Most need nothing from her this week, but a few have legal deadlines approaching, and she wants those few pulled out of the pile.

The `leave-tracker` skill is built for this job. It belongs to the Employment Counsel plugin, named `employment-legal`, in Anthropic's GitHub repository anthropics/claude-for-legal. The skill checks every open employee leave that has a hard legal deadline and surfaces only the ones that require a decision or action. She starts it with one command:

```
/employment-legal:leave-tracker
```

As with everything the plugin produces, the result is a draft for attorney review and not a legal conclusion. The plugin finds the issues, and the lawyer reviews, verifies and decides.